A clinical professor who supervises eight students in a family law clinic has one worry about bringing in an AI tool. If it writes the legal reasoning, her students will hand in work that they never thought through.

The `memo` skill in Anthropic's Claude for Law School Clinics plugin (legal-clinic, in anthropics/claude-for-legal) addresses this in its stated purpose. It describes the case analysis memo as the place "where the student's thinking lives" and sets the principle in bold: "The analysis is the student's." The skill "structures; it doesn't conclude."

In practice, the skill supplies the Issue, Rule, Application and Conclusion scaffolding and flags research gaps, and the student fills in the analysis. It also tells Claude to put a prominent "the analysis is yours" label on the output, so anyone opening the memo sees who is responsible for the reasoning.